**Q: I have the rejected JWT in hand from a Claude Workload Identity Federation exchange. What do I check first, and what comes after?**

Look at the Claude Console's authentication history first, because it usually names the failed step. If you still need to work from the token, go in this order:

1. Decode the JWT that you sent.
2. Check that `iss` equals the registered `issuer_url` byte for byte.
3. Check that `aud` contains the rule's `audience` exactly.
4. Compare `sub` with `subject_prefix`, and each `claims` entry with the same-named top-level claim.
5. Check that `exp` is in the future and `nbf`/`iat` are in the past, within the 30-second skew window.
6. Check JWKS (public key set) reachability for the issuer's mode, or key rotation for `inline`.